An infrastructure engineer keeps a close eye on what changes in her project folder. After switching some warnings, she wants to know exactly which lines Claude touched, especially since she wrote one rule with quotes around its value.

The hookify plugin's configure command flips each selected rule. Claude determines the current state from the option label, so an enabled rule becomes disabled and a disabled rule becomes enabled. It then reads the rule file and uses the Edit tool on the `enabled` field. To enable:

```
old_string: "enabled: false"
new_string: "enabled: true"
```

To disable:

```
old_string: "enabled: true"
new_string: "enabled: false"
```

The command also tells Claude to handle the value both with and without quotes, which covers her hand-written rule.